**Redirect URI for connector sign-up**

The redirect URI for sign-up with Claude from a connector, a beta feature, must point to the developer's authorization server. It is added on the OAuth app's **Settings** tab in the Claude Console and saved with **Save changes**. If a registered redirect URI already points to that server, no new one is needed. On a live app, adding a redirect URI can start a review, and the review can limit sign-in to test users.